**Which worker should I pick if my self-hosted Claude Managed Agents sessions need `/mnt/memory`?**

Pick `EnvironmentWorker` from the Python, TypeScript or Go SDK. It downloads every attached `memory_store` resource to `/mnt/memory/<store-name>/` and syncs that copy on an interval. The `ant` CLI worker leaves memory stores unmounted, and the C#, Java, PHP, Ruby and Rust SDKs don't have this support.

The mechanism differs from a `cloud` environment. There, Anthropic mounts the store at `/mnt/memory/<name>/` as a live FUSE mount. In a `self_hosted` environment the directory is a downloaded working copy with periodic sync. Memory stores aren't available at all for self-hosted sessions on Claude Platform on AWS or Claude Models on Google Cloud (Anthropic managed).